**Existing primitives first, Working Group referral second**

Before treating a finance-sector problem as a hole in the Model Context Protocol (MCP), one community group checks how far current MCP primitives and publicly shareable industry patterns already go toward solving it. Whatever gap remains unresolved then goes to the Working Group suited to it. This two-step sequence is the default approach of the MCP Financial Services Interest Group, known as FSIG.